**Decision guide: correlate, refuse or escalate in `root-cause-capa`**

In Anthropic's Claude for Manufacturing plugin, the `root-cause-capa` skill gives Claude rules for investigations that draw on timestamps from several plant systems. These questions follow those rules.

**Has alignment been verified?** Verification means four things were done. Every system's data was converted onto a single zone-aware timeline, with the zone named in the output. The known offset for each system, measured by the self-check during `onboarding`, was applied. At least one event visible in two systems was confirmed to agree, usually a production stop found in both the MES (manufacturing execution system) export and the historian. Finally, the residual uncertainty was stated.

- *If yes*, pattern checks can proceed.
- *If it cannot be verified*, Claude is told to refuse to correlate. Approximate matching is ruled out as a fallback, and so is softening the refusal with a hedge. The skill's illustrative example gives the logic: a clock error larger than the window being reasoned inside makes any correlation unsafe.

**Does a shift cross midnight?** A per-plant rule decides which production day such a shift belongs to. The skill has Claude write the shift boundary rule into the evidence appendix, where the quality manager can check it against what they know.

**Did the check expose a drift nobody knew about?** The skill's time-alignment reference treats that skew as a finding in itself, worth reporting to the plant's IT independently of the investigation. Its reasoning is that a historian several minutes off has been quietly corrupting every correlation anyone drew from it, including those done by hand in spreadsheets.